A graduate student in ecology has sketched a project in several steps: collect field readings, clean them, and share a summary with her lab. She doesn't know which add-on for her AI agent suits each step, and she isn't sure about the ones she installed last term.

The Claude Marketplace listing for the KitScout plugin describes both jobs. It says KitScout finds and verifies the right MCP server, skill or plugin for each step of a project. These are the kinds of tools an agent can be given, and the listing's claim covers verifying a tool as well as finding it. For tools already installed, the listing says KitScout checks them when the user asks, so she would request that check herself. The plugin's page is claude.com/marketplace/plugins/kitscout.